A platform engineer vets every add-on his team requests. For one of them, he wants to know at which moments in a session it runs, particularly around tool use and around the points where a conversation is compacted.

The Claude marketplace listing for the Abo Fles plugin names six entries that bear on this. Three concern tool calls: `PreToolUse` runs before a tool call, `PostToolUse` runs after a tool call, and `PostToolUseFailure` runs after a tool call fails. Two concern compaction: `PreCompact` runs before a conversation is compacted, and `PostCompact` runs after a conversation is compacted. The sixth entry is `PermissionDenied`, which appears by name with no description beside it. His notes on Abo Fles can record the timing for five entries and only the name for the sixth.